**Briefing for staff assigned to review Safety Cases**

You have been asked to review Safety Cases for a workspace on Enterprise Frontier Safeguards (EFS), which is in beta. EFS pairs storage that our organization owns with review of Safety Cases by our own people, and this briefing explains where your work sits.

**What happens before you see anything.** Anthropic's automated safety monitoring checks the workspace's traffic for patterns of misuse across many requests. No person looks at the content during that check. The monitoring is Anthropic's, and we can't add classifiers of our own to it.

**Why the findings come to you.** With EFS, Anthropic Human Review is always off. The arrangement differs for a workspace on Anthropic-managed storage: if Anthropic Human Review is turned on there, a small, specialized team at Anthropic can review what the monitoring finds. Such a workspace isn't on EFS.

**Where to look.** Safety Cases and Transcripts (readable copies of a prompt and response) arrive in our bucket. Sealed Safety Data, which is encrypted in Anthropic's format and which you can't read, is meant to go to that same bucket. If nothing arrives for you to review, ask the workspace administrator whether **Sealed Safety Data storage** and **Safety Case and Transcript storage** name one bucket. A different bucket under the second setting might receive no Transcripts or Safety Cases, even though the setting saved without an error.

**What you may write.** Your response files are the only thing our team writes to a bucket that receives Safety Cases. Keep notes, exports and anything else out of it, and don't edit, move or tidy the existing contents.